A new platform engineer at an online furniture retailer inherits an old script that adds people to Claude workspaces using an API key. He expects it to fail, since API keys can't perform the Claude Admin API's sensitive actions by default. It succeeds, and no teammate remembers changing anything.

Sensitive actions are requests that can change who has access, weaken an organization's protections, or move its data. Adding a workspace member is one. The setting **Allow API keys to perform sensitive actions** lifts the default block, and in some organizations Anthropic turned it on to keep existing scripts working.

The default therefore doesn't tell him how his own organization is configured. He should check the setting on the Claude Console Security page at https://platform.claude.com/settings/security. If it's on, a leaked key could perform these actions too, and it should be turned off once nothing needs it.